The `tool_result` continuation, in which you return client tool output in a new user message, serves every Claude API turn that has client `tool_use` blocks, whether or not a server tool call came with them. Turns made only of server tool calls need no `tool_result` from you, since their result blocks are normally already in the response. One exception remains: a server-only turn that comes back suspended, for example with `pause_turn`, is re-sent as-is. With the Resumable Messages beta enabled, `pause_turn` is continued with a resumption token.